Anthropic's Growth Marketing team built an agentic ad workflow, described in the July 24, 2025 article "How Anthropic teams use Claude Code". The workflow processed CSV files containing hundreds of ads, identified the underperformers, and generated new variations within strict character limits. It used two specialized sub-agents, and Anthropic reported that it generated hundreds of new ads in minutes instead of hours.